**Q: I'm benchmarking as many Claude models as possible on workflows where tools get called from code. Where do I get the broadest coverage?**

Run it on the Claude API, which lists 19 models for programmatic tool calling through the Messages API, more than any other platform. It is the only one with all four Mythos models: Claude Mythos 5.2, Mythos 5.1, Mythos 5, and Mythos Preview. The other 15 are Fable 5.2, 5.1, and 5; Opus 5.6, 5.5, 5, 4.8, 4.7, 4.6, and 4.5; Sonnet 5.6, 5.5, 5, and 4.6; and Haiku 5.5. For comparison, Google Cloud (Anthropic managed) and Microsoft Foundry (hosted on Anthropic) list 18, and Claude Platform on AWS lists 15.